Hook authors in Claude Code can match shell commands from the Bash tool with an `if` condition such as `Bash(tail *)`. The Monitor tool has shell commands of its own, and on October 30, 2026, release 2.1.314 made them matchable in the same way. To write such a condition, put the Monitor tool's name where Bash's would go, as in this `if` condition:

```
Monitor(tail *)
```